**What does "effort calibration" mean in a Claude model migration?**

*Saw the phrase and pictured some benchmarking run. What actually happens?*

It is a recommendation. When you run `/claude-api migrate`, the subcommand of the `claude-api` skill that moves code to a newer Claude model, effort calibration means the skill suggests a starting value for the request setting `output_config.effort` that suits the model you are moving to. For Claude Opus 5, for example, the suggested value is `high`, which is that model's default. The value varies by target: for coding and agentic use cases on Claude Opus 4.8 and Claude Opus 4.7, the recommendation is `xhigh`. Treat the suggestion as a starting point for your own workload.